A Netlify function written in the modern style begins with a default export of an async function whose parameters are `req` and `context`:

```js
export default async (req, context)
```

Claude Code users who want Claude to have guidance on this form can install a plugin whose skills cover it. Its marketplace listing describes the line as "the modern function syntax", and the plugin is called Netlify Skills.